**Q: Can I stop the legal-clinic plugin from writing drafts for my students? I want them to do the drafting themselves.**

Yes, with the Teach setting on the pedagogy dial, the option in Anthropic's legal-clinic plugin that controls how much the skills do. In Teach, the skill produces no work product. Students draft, the skill asks Socratic questions and gives feedback, and it shows a model only after two attempts.

The cold-start interview describes Teach as the slowest and most pedagogical of its three options, the others being Guide and Assist. It calls Teach good for clinics where learning is the primary goal. Choosing it records `teach` as the `pedagogy_default` value in the clinic's practice profile.